Amazon Bedrock, Amazon Bedrock (bedrock-runtime) and Claude Platform on AWS each support the Claude memory tool. The tool lets Claude create, read, update and delete files in a `/memories` directory that the developer's application stores, so information carries over between conversations. All three AWS options expose it through the Messages API, with status Available and coverage of all models, so memory tool support does not differ among them.